# Design Note: Scoping the Claude API Web Fetch Tool to Known Sites

This note covers an assistant that reads articles with web fetch, a server tool that the Claude API runs on the application's behalf. The assistant should read only from `example.com`.

```json
{
  "type": "web_fetch_20250910",
  "name": "web_fetch",
  "max_uses": 5,
  "allowed_domains": ["example.com"]
}
```

**Granularity is the domain.** An early draft listed `example.com/blog` to confine reading to the blog. That form works for web search, where a subpath matches anything after it, such as `example.com/blog/post-1`. Web fetch considers only the domain, so an entry with a path would never match a URL. The design therefore lists the bare domain.

**The organization's settings are the outer boundary.** Domain restrictions set in a request operate together with any configured for the organization in the Claude Console. A request can narrow the organization's allowed list but cannot extend it: entries outside that list cause a validation error. Allowing a domain that the organization blocks yields a `400` error identifying the entries in conflict.

**Entries stay ASCII.** Unicode characters permit homograph attacks, in which two names look alike but differ. A version of `amazon.com` spelled with a Cyrillic first letter is a separate domain and can slip past a filter. Both new and existing entries in allow and block lists are checked, for example in Python:

```python
suspect = [d for d in ["example.com"] if not d.isascii()]
```

**URL parameters reach the site.** When Claude fetches a page, the site's publisher might keep any parameters passed to the URL. This holds even when web fetch is configured to be eligible for Zero Data Retention.